A build engineer keeps a spare machine ready so that Claude Code sessions have a runner waiting. His provisioning script sometimes gets a blank session ID, and he plans to detect those calls by checking for a counter of zero.

These calls are pre-warming requests in Claude Code self-hosted environments (public beta on Team and Enterprise plans). When `--min-idle` is set, the `spawn-runner` hook receives requests that boot a standby runner ahead of any specific session. That runner registers unbound and claims queued work like a fixed-fleet runner.

For such requests, `CLAUDE_RUNNER_SESSION_ID` and `CLAUDE_RUNNER_SESSION_UUID` are empty, `CLAUDE_RUNNER_CLIENT_PLATFORM` is unset, and `CLAUDE_RUNNER_ATTEMPT` is `0`. His planned check is unreliable because a request for a real session can carry `0` too. The attempt value is a per-session counter for logging, not a retry count or a request count.